A legal operations manager expects a contract review tool to arrive with built-in numbers, such as how many days of renewal notice are enough, and is surprised to find none.

The saas-msa-review skill in Anthropic's claude-for-legal commercial-legal plugin ships with no defaults for these terms, because, it says, the right numbers vary by deal size, vendor leverage and the team's risk tolerance. Instead, Claude looks in `~/.claude/plugins/config/claude-for-legal/commercial-legal/CLAUDE.md` under `## Playbook`, then the matching side (sales or purchasing), for a `SaaS positions` section. There the team records its positions on auto-renewal notice windows, acceptable price escalators, data export rights, SLA (service level agreement) thresholds, subprocessor approval rights and deprecation notice. The manager's numbers for these terms belong in that section.